**Q: We want a monitoring agent to report production incidents by itself. Should it write some special alert format, or just a log entry?**

Neither. In Stage 6 (Maintain) of Claude Academy's AI-native SDLC playbook, Claude writes its finding as `intent.md`, in the same format a person would use in Stage 1 (Plan), so the finding goes through the pipeline like any other work. The playbook's example has a title, an author and status line, and six sections:

```markdown
# Intent: status endpoint 5xx after release 4f2c9e1
Author: monitoring agent (status_5xx_rate, 3 sigma). Status: draft.
## Problem
## Proposed outcome
## Affected users and systems
## Constraints
## Action already taken
## Open questions
```

The author line names the metric being watched and the tier that fired, here three standard deviations (sigma) above the mean. The status is marked as draft.